Testing a support-ticket classifier takes its team most of an afternoon, because their script sends one ticket to Claude, waits for the reply and then sends the next. Nobody wants to try a second prompt idea after a wait like that.

An eval runner, the script that feeds test cases to a Claude app and grades the outputs, should run its cases concurrently. Concurrency needs a bound, so the runner limits the number of in-flight requests with something like Python's `asyncio.Semaphore`, set near the account's rate limit. Each case takes a slot before calling the app and gives it back afterward.

A full pass then finishes in minutes instead of hours. That quick turnaround is what makes iteration practical: the team can change the prompt, rerun the tickets and read the result in one sitting.